**Q: What do I need before running the MongoDB fraud-review notebook for Claude Managed Agents? I assume vector search means a paid Atlas plan.**

There is no paid-tier requirement. A free M0 cluster runs everything in the MongoDB Atlas cookbook for Claude Managed Agents: vector search, full-text search, hybrid search with `$rankFusion`, and graph traversal. You need three things:

- Python 3.11+.
- Anthropic API access (an Anthropic API key).
- A MongoDB Atlas cluster, with its SRV connection string set as `MONGO_URI`.

The recipe also assumes Python and `pymongo` basics plus passing familiarity with the Claude API. If you have no cluster yet, the partner notebook `rag_using_mongodb.ipynb` walks through creating a free one and getting your `MONGO_URI`.